The `client-letter` skill in the legal-clinic plugin of Anthropic's anthropics/claude-for-legal repository includes a pedagogy check. Claude is told to read the supervisor guide for the practice area at `~/.claude/plugins/config/claude-for-legal/legal-clinic/guides/<practice-area>.md` and look at its `pedagogy_posture` setting, which controls how much of the letter Claude writes and how much the student writes. The possible values are `guide`, `assist` and `teach`. The skill falls back to `guide` when no guide exists, and also when a guide exists but sets no posture.